To give Claude a weather lookup with Zod-validated input and receive only the finished answer, define the tool once and await the beta tool runner in the Anthropic TypeScript SDK. The runner invokes the tool's `run` function automatically and resolves to the final message.

```ts
import Anthropic from '@anthropic-ai/sdk';
import { betaZodTool } from '@anthropic-ai/sdk/helpers/beta/zod';
import { z } from 'zod/v4';

const anthropic = new Anthropic();

const weatherTool = betaZodTool({
  name: 'get_weather',
  inputSchema: z.object({ location: z.string() }),
  description: 'Get the current weather in a given location',
  run: (input) => `The weather in ${input.location} is foggy and 60°F`,
});

const finalMessage = await anthropic.beta.messages.toolRunner({
  model: 'claude-sonnet-5-6',
  max_tokens: 1000,
  messages: [{ role: 'user', content: 'What is the weather in San Francisco?' }],
  tools: [weatherTool],
});
```

The helper that builds the tool is `betaZodTool`, paired with `z` from `zod/v4`.